The `Pinecone` class, imported from the `pinecone` Python module of `pinecone-client==3.1.0`, configures the client that talks to the Pinecone vector database in the Claude Cookbook tutorial "Claude RAG agents with LangChain v1", published March 14, 2024. It takes the key through its `api_key` argument, and the tutorial stores the client in a variable called `pc`:

```python
from pinecone import Pinecone

PINECONE_API_KEY = "<YOUR_PINECONE_API_KEY>"
# configure client
pc = Pinecone(api_key=PINECONE_API_KEY)
```